**Q: Hi! First time using a cloud marketplace. I read that Claude usage is reported every hour, so should I load a balance up front to cover all those charges?**

There's no balance to load. Claude Platform on AWS and Claude in Microsoft Foundry are both postpaid: payment is in arrears only, and neither offers prepaid credits.

The hourly part is metering, which is separate from invoicing. Each hour Anthropic reports a quantity of Claude Consumption Units (CCUs), the marketplace billing unit worth $0.01 USD each. The report goes to AWS Marketplace for Claude Platform on AWS and to the Azure Marketplace for Claude in Microsoft Foundry. Invoices are issued monthly, so you pay for usage after it has happened.